Before every release, Leila opens a dozen browser tabs to confirm that each pull request (PR) was approved and that the build passed. She works on a payments dashboard and would like those lookups done for her.

The `/deploy-checklist` skill in Anthropic's Engineering plugin tells Claude to do this work when the matching MCP connectors are available. The skill refers to them by the placeholders `~~source control` and `~~CI/CD`.

With source control connected, Claude is told to pull the release diff and the list of changes, and to verify that all PRs are approved and merged. With CI/CD (continuous integration and delivery) connected, it is told to check build and test status automatically and to verify that the pipeline is green before the deploy.

These steps depend on the connectors. Without them, the command still works standalone from what Leila tells it.